**Identity providers that omit the id_token on refresh**

Some identity providers (IdPs) hand back an id_token during a refresh only if the request asks for `openid` once more. The Claude apps gateway gained an option for such providers on September 3, 2026, in the Claude Code 2.1.260 release. An admin whose IdP behaves this way should look for the option named `oidc.scope_on_refresh`.